Reviewing a pull request for an audiobook recommendation service, a senior engineer spots a helper that trims every key identifier down to its last path segment. The author wrote it for Azure and now calls it for a Google Cloud key as well.

That helper would send the wrong value. When the Claude Platform Admin API adds a customer-managed encryption key (CMEK), the `key_name` field of `provider_config` changes meaning with `type`. For `"azure"` it is the key name alone, while the vault is given in `vault_uri`. For `"gcp"` it is the full key resource name, covering project, location, key ring, and key. The Google Cloud call in the Python SDK keeps the path whole:

```python
import anthropic

client = anthropic.Anthropic()

external_key = client.organization.external_keys.create(
    display_name="<friendly-name>",
    geo="us",
    provider_config={
        "type": "gcp",
        "key_name": "projects/<your-project-id>/locations/<region>/keyRings/<your-keyring-name>/cryptoKeys/<your-key-name>",
    },
)
```